**Q: I've worked with HubSpot for years. My guess is that lead-triage shouldn't rely on the `onboarded` flag to decide a portal is empty. Is that how it's written?**

A: Yes. In the lead-triage skill from Anthropic's small-business plugin, the contact count is the test. `get_user_details` returns an `onboarded` flag, but a portal can report `onboarded: false` while holding hundreds of contacts, so the flag alone never decides it.

If the pull returns zero contacts of any lifecycle stage, the skill treats the portal as empty rather than wrongly filtered. Claude is told to say so in one line and offer either HubSpot's own setup (`manage_onboarding`, action `SET_GOAL`) or the "No HubSpot?" path, which scores a CSV export or pasted list. It is told not to diagnose lifecycle stages on a portal with nothing in it.